Extracted RFQ fields, quote cost lines, cited work orders, recurrence findings and trade study scores are different outputs of the Claude for Manufacturing plugin, yet each of them independently needs to show where its worked-out values came from. Because the same need appears across all of them, it was not written as a set of individual skill rules. The plugin's contracts README in anthropics/claude-plugins-official sets it down as one shared rule for every handoff contract between skills: each derived field carries its provenance.